An agent can authenticate to a vendor API with a key it never holds, as Anthropic's road trip planner quickstart shows. Inside the sandbox, an environment variable such as `$NATIONAL_PARK_SERVICE_API_KEY` contains only an opaque placeholder. The real key replaces it at egress, on the way out to the vendor, and only if both the host and the position in the request are allowed. Claude Managed Agents vault credentials set the permitted position through the `injection_location` field.